**Q: I've got piles of unstructured text and want to ask questions that chain across connections, like who is linked to what through whom. Can Claude help turn the text into something queryable?**

What you're describing is a knowledge graph, and Claude can help build one. See "Knowledge graph construction with Claude", an Anthropic recipe from March 2026 in the Claude Cookbook at platform.claude.com/cookbook. It starts from unstructured text and uses Claude for four jobs: entity extraction, relation mining, deduplication, and multi-hop graph querying. Multi-hop querying, which follows several links in sequence, is the part that answers chained questions like yours. The recipe appears under RAG & Retrieval and Tools.